Rakuten's agents with memory remembered what went wrong in past sessions and avoided repeating those mistakes, according to Yusuke Kaji, the company's General Manager of AI for Business. In Anthropic's July 2026 article he called not having to steer mid-run the biggest productivity win from Claude Fable 5. The total number of tasks kept climbing, while those that truly needed a human stayed at a focusable level.